Task Manager for GoHighLevel is a plugin listed in the Claude marketplace at claude.com/marketplace/plugins. It lets users run their GoHighLevel tasks from the chat. The plugin can produce a plan for today, show overdue and open tasks by person, create new tasks from plain words, set new dates and mark tasks as done. Project boards are covered as well, but only when Project Management is turned on in the user's GoHighLevel location.